**Troubleshooting: a Claude app eval report shows no cost and no truncation flags**

**Symptom.** The eval runner, the script that sends each test case through your Claude application, finishes its run. The report, however, cannot say what the run cost or which outputs were cut short.

**Cause.** The report derives those from three fields that have to be recorded for every case: `model`, `usage` and `stop_reason`. If they are missing from the per-case records, cost cannot be computed and truncation cannot be flagged.

**Where to look.** Open the flow's entry point, the function, endpoint or script that takes user input and returns the output under test. You should already be reading it to learn the model, provider, system prompt, tools and output form. Check whether it passes the three fields along. A streaming proxy or wrapper may forward the generated text without surfacing them.

**Fix.** Make a small additive change to the proxy's or wrapper's final event so that it also carries `model`, `usage` and `stop_reason`. Additive means that the fields are added to what the event already contains. Then have the runner store them with each case.

**Prevention.** Every eval should satisfy a health checklist with five areas: task design, harness design, metrics hygiene, grader design, and whether the eval is able to detect the change you are testing. Treat its items as construction requirements for the runner, the grader and the case set while you build. Run through it once more before the first full paid pass. When you inherit an existing eval, use the same checklist to verify it.